A reviewer trained in defensive programming sees that a patch to the Anthropic SDK for Rust uses a server reply without inspecting it, and she starts typing a suggestion to add a check. REVIEW.md in Anthropic's anthropic-sdk-rust repository tells her to drop it. Reviewers don't report a missing runtime check of an API response, a missing runtime type check of input the caller's types cover, or missing client-side validation, and they don't suggest one as an idiom or for robustness.

She may still raise it in two cases. One is a value that decides a security or permission question. The other is reading into an error body that may not be an object, where that read would otherwise throw, though the fields it reads still pass through as-is. Separately, what an application can do to its own process, credentials or telemetry is not reported.